The `configs` array of `BetaManagedAgentsAgentToolset20260401Params::with()` is where PHP code disables the web tools of a Claude Managed Agents agent. It takes one entry per tool: `BetaManagedAgentsWebFetchToolConfigParams` for `web_fetch` and `BetaManagedAgentsWebSearchToolConfigParams` for `web_search`, each built with `enabled: false`. These calls are written for PHP SDK 1.0.0+, since older releases need a `type:` argument on most `::with()` calls.

```php
use Anthropic\Beta\Agents\BetaManagedAgentsWebFetchToolConfigParams;
use Anthropic\Beta\Agents\BetaManagedAgentsWebSearchToolConfigParams;

// Passed as configs: $configs
$configs = [
    BetaManagedAgentsWebFetchToolConfigParams::with(enabled: false),
    BetaManagedAgentsWebSearchToolConfigParams::with(enabled: false),
];
```